**Q: I keep hearing people talk about "chaining" when they build apps with Claude. What does that actually mean?**

A chaining workflow takes one large task and breaks it into smaller subtasks that run one after another. Your application does not ask Claude to handle the whole job in a single request. It spreads the work over several requests, and each of those requests has a narrow focus.

Take a tool that produces short videos for social media. One massive prompt could ask Claude to choose a topic, research it and write the script. The chained version makes those three separate requests: first select the most interesting topic, then research that topic, then write the script.